Volunteers maintaining an open-source JavaScript project run a nightly agent on `claude-opus-5-6` that inspects the repository through a shell. One maintainer wants a rule for how much a single step takes out of the run's token allowance.

Under a task budget, the beta Claude API feature that gives Claude an advisory countdown (`output_config.task_budget`, header `task-budgets-2026-03-13`), the rule is simple addition: content Claude has not seen before plus tokens Claude generates.

Anthropic's worked security-audit example shows it on the second request. The client resends the history with a 2,800-token `npm audit` tool result attached. Claude spends 4,000 tokens on thinking and a second tool call, `grep -rn "eval(" src/`. The charge is 2,800 + 4,000 = 6,800 tokens, taking the countdown from about 95,000 to about 88,200. The resent messages add nothing. Only the model sees this countdown; the response `usage` object has no `task_budget` information.